An antiques dealer's agent browses estate-sale sites all over the world, and its approval dialog pastes in the raw page address and action details. The developer realizes that some of that text is written by whoever runs the site.

With the beta browser toolset in the Claude Python and TypeScript SDKs, both the URL and the call's input given to the `confirm` callable can carry text from the page. Every character outside printable ASCII in them should be escaped before a person reads the prompt. In Python, one call does it:

```python
import json

def shown(value: object) -> str:
    return json.dumps(value, ensure_ascii=True, indent=2)
```

TypeScript needs a replacement pass after `JSON.stringify` that produces `\uXXXX` escapes:

```typescript
const shown = (value: unknown): string =>
  JSON.stringify(value, null, 2).replace(
    /[^\n\x20-\x7e]/g,
    (match) => `\\u${match.charCodeAt(0).toString(16).padStart(4, "0")}`
  );
```

The helper is applied to the URL and to the input separately.